`build-zoom-rest-api-app`, the Zoom REST API reference skill of the partner-built Zoom plugin in Anthropic's knowledge-work-plugins repository, keeps its documentation under `rest-api/` in four folders:

```
rest-api/
├── concepts/
├── examples/
├── troubleshooting/
└── references/
```

The `concepts/` folder explains API architecture, authentication flows and rate-limiting strategy. Complete working code sits in `examples/`, covering meetings, user management, recording downloads via webhooks, a webhook server and GraphQL queries. Common errors and common issues are in `troubleshooting/`, and `references/` holds 39 domain-specific reference files.